**What else goes when the wait tool goes**

A recipe and grocery planning app used to let Claude pause while slow store stock checks finished. The developer is moving a conversation to a model without support for this. He has rewritten each check to have one final result and wants to know how much history he has to scrub.

In the Claude Messages API, the last step of turning async tool calls into ordinary calls is removing the wait tool from `tools`, when the error's fix calls for it. The `does not support async tools` error is one such case if the model is kept.

Along with that entry, he removes any `tool_addition` or `tool_removal` block that refers to the wait tool. These blocks make mid-conversation tool changes. Earlier wait calls and their results can stay in `messages`, so the turns where Claude waited need no editing.